Marcus leads a team that reviews code in an in-house tool, and he also records Claude Code tutorials. The pull request link at the bottom of his terminal sends him to github.com, so he retypes the address by hand. He also crops every video because the opening screen shows his long, cluttered folder path.

Claude Code 2.1.119, released April 23, 2026, added one control for each problem. The `prUrlTemplate` setting pointed the footer PR badge at a custom code-review URL in place of github.com. The `CLAUDE_CODE_HIDE_CWD` environment variable hid the working directory in the startup logo.

The first is a Claude Code setting, while the second is an environment variable. On 2.1.119 or later, Marcus can configure `prUrlTemplate` for his review tool and set `CLAUDE_CODE_HIDE_CWD` before recording.